`repo_ids` lists the numeric GitHub repository IDs that a Claude Code agent proxy profile can read and write to. The field sits in a `github_access` entry of the Compliance API activity `ccr_agent_proxy_profile_created` and follows the same order as `repos`. These IDs are the authoritative identity of the granted repositories, and access is enforced against them. By contrast, the owner/name strings in `repos`, populated when `access_mode` is "list", are display-only labels resolved when the event was recorded. They may lag a rename, and a repository with an unavailable name is shown by its numeric ID.